**Check a stored login, then shelve it**

A film-festival submissions tool has accumulated old authorizations for outside tool servers. A developer plans a script that tests each one and sets aside those no longer wanted. She figures that testing is harmless enough for read-only access.

On Claude Models on Google Cloud (Anthropic managed), these authorizations are credentials stored in vaults, and neither step is read-only under Google Cloud IAM. Checking a stored MCP OAuth credential needs `vaults.verify`:

```
POST /v1/vaults/{vault_id}/credentials/{credential_id}/mcp_oauth_validate
```

Setting one aside needs `vaults.archive`, which authorizes archiving a single credential as well as a whole vault:

```
POST /v1/vaults/{vault_id}/credentials/{credential_id}/archive
POST /v1/vaults/{vault_id}/archive
```

`roles/claude.viewer` holds neither permission, so all three calls would fail with HTTP 403. The script has to run as `roles/claude.user` or `roles/claude.admin`.